**I'm new to Claude Code and tried attaching a 300-page manual as a PDF. It failed. How do I get Claude to read it?**

An attached PDF is capped at 100 pages and 20MB, and going over either produces `PDF too large (max 100 pages, 20MB)`. You have two ways around it.

First, skip attaching the whole file and ask Claude to read a page range with Claude Code's Read tool. Those page-range reads render pages with `pdftoppm`, which comes with poppler-utils, so they can fail if it isn't installed.

Second, extract the text with a tool like `pdftotext` and give Claude the path of the output file.